**`user_profile.program_status_updated` needs a companion check**

The `user_profile.program_status_updated` webhook event on Claude Platform signals that a customer's Enterprise Frontier Safeguards (EFS) status might have changed. A platform offering EFS to its customers has to pair it with a scheduled check, because these changes produce no event:

1. The status becomes `pending` because the platform marked the customer.
2. A user profile without EFS approval is declined.
3. The change happens before the webhook endpoint is registered, or while it is disabled.
4. The last delivery retry for the change fails.
5. A user profile is deleted.